**Q: Square connector in Anthropic's Small Business plugin: what's in it, and are there any gotchas?**

The plugin's connector map says the Square connector holds orders with line items, a catalog with images, inventory counts, payments and payouts, and that the merchant record carries country and currency. Two limits are worth knowing. Payments list one location per call, so skills iterate over the locations. Payouts can also be structurally absent on a production account, even though the connector holds them in general. Square appears in two of the map's connector categories: it counts as a payments connector and as a storefront.